**Which field from Get Workspace goes into the key policy?**

*I've got a Get Workspace response from the Claude API open, and I'm about to limit our AWS KMS key to this workspace. I don't want to paste the wrong identifier. What should I be looking for?*

Look for `compartment_id`. The Get Workspace endpoint returns the workspace's compartment ID in that field, and the compartment ID is what the AWS KMS key policy lists to let a workspace use a customer-managed encryption key (CMEK). In the workspace-limited `AllowAnthropicCMEKCrypto` statement, it goes in this part of the condition:

```json
"StringEqualsIfExists": {
  "kms:EncryptionContext:anthropic:compartment_uuid": ["<COMPARTMENT_UUID>"]
}
```

The same value appears in the Claude Console as **Compartment ID**, under **Encryption key** on the Data retention page.